**As an Owner on Claude Enterprise, how do I work out which of a connector's tools are the ones that display an app in chat, before I block them for the company?**

Look them up in your own connectors list first. Go to https://claude.ai/customize/connectors/yours, open the connector, and look under **Interactive tools**. Note the names you find there, since these are the tools to block.

With that list in hand, go to **Organization settings > Connectors**, select the same connector, and choose **Blocked** for each tool you noted. The procedure is available to Owners on both Team and Enterprise plans, and the resulting block applies to everyone in the organization who uses the connector, with no override for individual users.